**Q: I assumed MCP tools in Claude Managed Agents just run without approval once the server is connected. Do I need to add something so a human checks them first?**

That assumption is backwards. The `mcp_toolset`, which covers tools from MCP servers, has `always_ask` as its default permission policy, and the recommendation is to leave that default in place. `always_ask` is the policy for any tool that a person must review before it runs, so you can also put it on tools other than MCP ones. A typical arrangement sets the prebuilt toolset's `default_config` to `permission_policy: {type: auto}`, where the server runs safe calls, denies high-risk ones and pauses unclear ones, then adds `always_ask` to the individual tools that need human review.